**Q: I got a refusal back from the Claude Messages API. What exactly do I do to claim the discount on my retry, and is there a deadline?**

The deadline is 5 minutes. Fallback credit, a beta feature that makes a retry on another model cheaper, is redeemed like this:

1. Send the beta `fallback-credit-2026-07-01` on the original request, and again on the retry.
2. Read the token from the refusal at `stop_details.fallback_credit_token`.
3. Resend the same request to a permitted fallback model within 5 minutes, placing the token in the `fallback_credit_token` parameter.

"Same request" is strict: the prompt, tools and thinking blocks have to be repeated exactly. As an example pairing, a refusal from `claude-opus-5-5` can be retried on `claude-opus-4-8`.